**Runbook: a phased cutover from an existing Anthropic organization**

This runbook is for a team that already has an Anthropic organization, including one used directly with the Claude API, and wants to adopt Claude Models on Google Cloud (Anthropic managed). That offering is the Claude API run by Anthropic, with access and billing handled by Google Cloud. The existing organization can't be converted, so every phase targets a new one.

**Phase 1: create the destination.** Complete account setup so that the new organization exists before any traffic moves.

**Phase 2: rebuild access and configuration.** API keys, workspaces and Claude Console settings aren't carried across. Recreate the workspaces and settings you need. For access, grant IAM roles on the Google Cloud project; this replaces creating API keys.

**Phase 3: list stored resources.** Files, skills, batches and Claude Managed Agents resources stay in the old organization. For each workload, write down which of them it depends on and decide how to handle them.

**Phase 4: review retention terms.** If the old organization has a zero data retention (ZDR) arrangement, it doesn't apply to the new one. ZDR for the new organization is requested from the Anthropic account representative, and it might not cover every model. Hold back workloads that rely on ZDR until this review is done.

**Phase 5: shift traffic.** Update the integration, check the features it uses, and check the new offering's rate limits before production traffic moves. Because the two organizations are independent, both can serve requests at once and workloads can move one at a time. The old organization's billing continues as it is.